**Q: I spent an afternoon building a brand guidelines skill, uploaded it fine, and Claude just ignores it when I ask for slides. What should I look at?**

Work through four checks:

1. **Toggle:** verify the skill is turned on in your skills list. Disabled skills aren't available to Claude.
2. **Description:** make sure the skill's description field clearly explains when the skill should be used. A specific description tells Claude when to invoke it.
3. **Instructions:** confirm they are clear and well-structured.
4. **Your request:** be more explicit and name the skill, for example "Use my brand guidelines skill to create a presentation."